Inside a low-code workflow builder, a developer at a furniture maker has only a generic web-request block: a method, a path and a table of headers. She wants it to fetch the company's Claude add-ons every morning. The Plugins API for Claude Enterprise organizations works without the SDK or the `ant` CLI, provided the request carries the headers itself:

```
GET /v1/organizations/plugins
x-api-key: <Enterprise Admin API key>
anthropic-version: 2026-10-21
```

The `x-api-key` header holds the Enterprise Admin API key, which for this `GET` can have the `read:plugins` scope. The version header has to be filled in by hand, since it is the SDK and the CLI that would otherwise send it. If she later adds a step with a JSON body, that request takes a third header, `content-type: application/json`.